A developer running a tutoring app kicks off an overnight cleanup of her agent's notes about students, and her script prints "pending" and exits. Nothing is broken. She created a dream, the Claude Managed Agents job (research preview on the Claude API) that reads a memory store plus past session transcripts and produces a reorganized store. Dreams are asynchronous and typically need minutes to a few hours, with the number of input transcripts driving the duration.

Her script should fetch the dream again by ID until it finishes. In the Python SDK, starting from the `dream` object returned at creation:

```python
import time

while dream.status in ("pending", "running"):
    time.sleep(10)
    dream = client.beta.dreams.retrieve(dream.id)
    print(f"status={dream.status} input_tokens={dream.usage.input_tokens}")
```

Each pass refreshes the status, and `dream.usage.input_tokens` reports the input tokens consumed so far.